A string such as `rbac_group_012rppKaSVsmTo6NqRDXQXNF` in a Claude API group record is the group's identifier, given as a tagged ID. After calling Get Compliance Group at `GET /v1/compliance/groups/{group_id}`, code that needs to know which group the returned object describes reads this value from the `id` field. Unlike `roles` or the timestamps, it is typed as a plain string with no null option.